# Questions and Answers About SEP-932 and the MCP Proposal Process

**What is SEP-932?**
It is the proposal titled "Model Context Protocol Governance". David Soria Parra authored it, it was created on 2025-07-08, its type is Process, it had no sponsor, and its pull request is #931.

**What did it establish?**
SEP-932 set out the formal governance model of the Model Context Protocol (MCP) project: how the project is organized, how decisions are made, and what guidelines contributions follow. It also introduced the Specification Enhancement Proposal (SEP) process, the mechanism for managing changes to the protocol.

**What was the SEP process meant to ensure?**
The proposal listed four outcomes. All protocol changes are reviewed thoroughly, community input is gathered in a systematic way, design decisions are documented for posterity, and implementation precedes finalization.

**How does a governance proposal have a reference implementation?**
For SEP-932 the implementation was written material delivered in PR #931. It comprised two documentation files: the complete governance documentation in one, and the guidelines for the SEP process in the other.

**Can SEP-932 be relied on for today's protocol requirements?**
No. Its status is Final, and it is kept as a historical record of what was accepted. Changes to the protocol after finalization are absent from it, so authoritative requirements come from the current MCP specification and its changelog.